**Faster responses without giving up needed capability**

A team that wants Claude to respond sooner still has to meet what its use case demands, which makes speed and capability two things to weigh together. Because each Claude model has its own capabilities and performance characteristics, there is room to find a better fit. The reference answers in the Claude Cookbook's retrieval augmented generation guide, published July 2, 2024, pointed to a key lever for lowering latency: choosing the right Claude model.